**Does making a service account key organization-scoped turn it into an admin key for Claude workspaces?**

Scope alone doesn't do that. The Admin API's workspace endpoints accept a personal or service account key scoped to the organization, but the key has the permissions of its user or service account and nothing more. What it can do depends on what that account is allowed to do.

Two other credentials are accepted: a Console Admin API key and an access token with the `org:admin` scope. Keys scoped to a single workspace, including workspace keys, don't work. If your organization runs on Claude Platform on AWS or Claude Models on Google Cloud (Anthropic managed), call the endpoints with that platform's own base URL and credentials instead.